**Set Plugin Installation Setting: writing the same value again**

Set Plugin Installation Setting, part of the Plugins API for Claude Enterprise organizations, changes nothing when the value written is one the target already holds of its own. A target is either the whole organization or one RBAC Group. The words "of its own" matter. A Plugin that only inherits its marketplace's default is a different case, because writing the `organization` target ends that inheritance even if the value equals the default.